**Comparing the three review levels in Claude's Code Review**

Anthropic's Claude changelog carried an entry titled "Code Review now has three review levels." It announced that Owners can now choose how thorough Code Review is by picking one of three settings, called review levels: Quick, Standard or Deep. The entry is listed for Team and Enterprise account types.

The levels differ along three lines: how thorough the pass is, how long it takes and how much it costs.

| Level | Thoroughness | Time | Cost | Default |
|---|---|---|---|---|
| Quick | A lighter pass | Fastest of the three | Costs the least | No |
| Standard | Balanced against speed and cost | Balanced against depth and cost | Balanced against depth and speed | Yes |
| Deep | The most thorough pass | Takes the longest | Costs the most | No |

Quick and Deep mark the two ends of the range. Quick gives up some depth and in return finishes first and carries the lowest cost. Deep examines the code most thoroughly, and it is both the slowest and the most expensive level. Across these two, thoroughness rises together with time and cost, so the cheapest level is also the fastest, and the deepest level is also the one with the longest wait.

Standard is the level that Anthropic describes as "a balance of depth, speed, and cost." It is also the default, so Quick and Deep are the two levels that an Owner selects in place of it.